Owen, a senior developer at a ticketing company, likes the idea of software that repairs production bugs overnight, but he refuses to let unreviewed changes land. He asks how he would see what was changed before it ships.

The automated debugging workflow with Claude has a review point built in. The workflow is a GitHub Action that runs daily, fetches CloudWatch logs and has Claude attempt a fix for each unique error. In its last step it commits the fixes and automatically opens a pull request. Owen reads that pull request and verifies the fixes before merging, helped by the detailed explanation that comes with each fix.

One setup detail matters here: the workflow needs proper repository write permissions to create pull requests, so Owen should confirm those when he configures the GitHub Action.